**The Allow package managers checkbox in Claude Code cloud environments**

**Allow package managers** is a checkbox under the **Limited** network access level of a Claude Code cloud environment. While it is checked, cloud sessions can reach the default allowed domains, a list covering package registries, version control hosts, container registries and more. A new environment comes with it checked. An organization that has the unified HIPAA configuration applied should look at that configuration's network access rules for the domains its sessions can reach.